**Retrospective: a gap in a cursor-only Activity Feed reader**

*Background.* In this example, a team's security information and event management (SIEM) connector read the Activity Feed of Anthropic's Compliance API with no `activity_types[]` filter. It was therefore already collecting Security posture activities (`org_security_control_attestation_updated`), which record changes to attestations. An attestation is a person's recorded statement about a security control. Only a filter that omitted that type would have kept these activities out.

*What happened.* An administrator attested to `directory_sync_enabled`, and the event never showed up in the SIEM. Other activities from the same hour were all there.

*Cause.* The connector saved its cursor after each run and requested only what came after it. Security posture activities can become queryable later than the feed's usual 1-minute indexing lag, carrying a `created_at` that is already in the past. By the time this one could be read, the cursor had moved beyond it. Reading every activity type gave no protection, because the loss came from only ever moving forward.

*Changes made.*

1. Every run now re-reads the previous 4 hours and discards any activity whose `id` is already stored.
2. A second job repeats the same loop once a day with a 15-day window. It picks up an activity that becomes queryable up to 14 days after its `created_at`, and it recovers what was missed if the frequent runs fail or stop for longer than 4 hours.
3. The connector records when it stored each activity. The team's alert for Security posture changes now uses that stored time in place of `created_at`, following Anthropic's "Detect changes in Security posture" page.